A regional soccer league put three MCP servers behind its Claude Enterprise MCP tunnel: rule documents, fixtures and referee assignments. The developer's plan was to register a single address in claude.ai for all of them.

That won't cover them, because each MCP server needs one custom connector of its own. Each connector's URL joins three parts: the route name, the tunnel domain shown on the tunnel's page, and the server's path. For the rule documents, with route `docs`, domain `abc123.tunnel.anthropic.com` and path `/mcp`, the URL is:

```
https://docs.abc123.tunnel.anthropic.com/mcp
```

The route name comes first, as a label in front of the tunnel domain, and the path follows the hostname. The developer builds the other two URLs the same way from their own route names and paths, then gives all three to an Owner, who adds the connectors in claude.ai.